**The Cowork finance plugins are open source, so the market data they pull in is free too, right?**

Not necessarily. The financial analysis core plugin includes MCP connectors, which link Claude to third-party financial data providers, but access to them may require a separate subscription or API key from the provider in question. Contact your data provider for the details. The providers with connectors include Daloopa, Morningstar, S&P Global, FactSet, Moody's, MT Newswires, Aiera, LSEG, PitchBook, Chronograph, and Egnyte. Because these shared connectors ship in the core plugin and the other financial services plugins use them, financial analysis is the one to install first in Cowork.